When an architecture firm deployed the connection for its drawing-lookup assistant, the engineer called the install `plans-link`. Now she is writing a repair runbook, and every example command mentions a name that her cluster doesn't use.

The Claude Enterprise MCP tunnel repair steps assume the install name `mcp-tunnel`. An install with another name substitutes its own in each step and command, and that includes the documentation pages that a repair links to. Checking the Helm release history therefore becomes:

```bash
helm history plans-link -n plans-link
```

Two more defaults belong in her runbook, and both hold unless a step says otherwise. Helm commands use `values.yaml`. Docker Compose commands run in the install's deployment directory, so a colleague on Docker Compose changes into that directory before running one.